**What an action file contains**

An action in Anthropic's Email Agent Demo is a TypeScript file stored in `agent/custom_scripts/actions/`. It exports a `config` object, which defines the template's metadata and parameter schema, and a `handler` function, which executes the operation with the parameters it is given. The work itself goes through methods of `ActionContext`, the object that offers the email API, email sending, AI calls and more.

```typescript
export const config: ActionTemplate = { /* metadata and parameterSchema */ };

export async function handler(
  params: Record<string, any>,
  context: ActionContext
): Promise<ActionResult> { /* operation */ }
```